**Sequence design, structure databases and compound databases in Claude**

Designing a sequence with LigandMPNN, SolubleMPNN, or ProteinMPNN is the job of the Claude Science plugin named Protein design. If the need is instead a lookup in RCSB PDB, EMDB, or AlphaFold DB, the plugin that fits is Protein structure. Work that draws on ZINC22, Rhea, PubChem, ChEMBL, ChEBI, and BindingDB falls to Small molecules. These are distinct plugins within Claude Science, which you turn on in Claude.